A retail-analytics team runs its product on Claude Platform on AWS. A developer wants a scheduled job to pull the record of Anthropic staff viewing the team's data, and he has started looking for somewhere to store a new secret key for it.

No such key is needed. The records are Access Transparency's `anthropic_access` events, found in the Compliance API Activity Feed. On Claude Platform on AWS, a caller reads that feed by signing each request with AWS credentials, which takes the place of a Compliance API key.

Permission comes from IAM. The IAM principal that signs the job's requests needs this action:

```
aws-external-anthropic:ListComplianceActivities
```

He grants that action to the job's principal and has the job sign its requests. The Compliance API must also be on for the organization, or the events can't be read.